**Q: I assumed Box skipped building its own document generation because hardly anyone was asking for it. Is that what happened?**

No, the demand was there. Anthropic's Box case study says early customers of the Box Agent, Box's AI agent, consistently requested the ability to generate presentations, documents and other file formats. Box decided against an in-house build because it didn't make sense in terms of timing, effort or focus. Building it would have meant standing up a distributed code-execution environment across Box's data centers and meeting the 5-nines reliability bar that Box's customers expect. Box's team estimated that path at months of engineering time, so the company turned to Anthropic's Skills API for the generation itself.